After each change to a Google Cloud project's key or bucket settings for Claude, Kwame's automation at an agricultural software company writes the raw reply to a log. He would rather check the reply's shape and pull out specific fields, but he has been guessing at their names.

The reply comes from the Claude API's beta Update Google-Managed Project Data Controls endpoint, `POST /v1/organizations/providers/google/projects/{project_number}/data_controls`. A successful call returns HTTP 200 with an object whose `type` is `"google_managed_project_data_controls"`. It has five top-level fields: `cmek`, `project_number`, `storage`, `type` and `updated_at`.

The object describes one project's encryption key and storage bucket settings for Claude on Google Cloud's Agent Platform. `cmek` covers the customer-managed encryption key control, and `storage` covers the customer-owned storage control. Kwame's check confirms the 200 status and the `type` value, then records `project_number` and `updated_at` next to the two controls.